**Q: My skill is up on GitHub now, and it pairs with an MCP server that we maintain. What comes next?**

Update the documentation in your MCP repo. After hosting on GitHub, Anthropic's "The Complete Guide to Building Skills for Claude" recommends adding a section to the MCP server's documentation that does three things. It links to the skill, it explains why using the MCP server and the skill together is valuable, and it provides a quick-start guide. The guide lists this as the second step of its recommended approach, between hosting on GitHub and creating an installation guide.